**We deploy on Microsoft Foundry, and someone said custom tools need a top-tier model or Anthropic's own API. Are we out of luck?**

Neither restriction exists. Custom tools, meaning the tools you define yourself, are available on every Claude model, and Microsoft Foundry offers them through the Messages API. The platform affects which API you can use them with:

| Platform | Custom tools available through |
| --- | --- |
| Claude API | Messages API, Managed Agents |
| Amazon Bedrock | Messages API, Managed Agents |
| Claude Platform on AWS | Messages API, Managed Agents |
| Claude Models on Google Cloud (Anthropic managed) | Messages API, Managed Agents |
| Amazon Bedrock (bedrock-runtime) | Messages API only |
| Claude Models on Google Cloud (Google managed) | Messages API only |
| Microsoft Foundry | Messages API only |

On Foundry, define them in the request's `tools`.